**Testing that an MCP server rejects bad arguments readably**

Bad arguments sent to an MCP tool need to produce a tool error that the model is able to read. A test can confirm this by sending one invalid input with `client.callTool` and asserting that the result's `isError` equals `true`. One example is the one-character query `"j"` passed to `example_search_users`, checked with `assert.equal(invalid.isError, true, "a one-character query should be rejected")`, where `invalid` is the call's result. The same test should also exercise read-only tools using realistic arguments. Both instructions come from the self-check advice in the Node/TypeScript SDK v2 guide of Anthropic's mcp-builder skill.